A slide-deck builder gives Claude a tool of its own for creating a presentation, and the tool's input holds the full text of twenty slides. Users see an empty canvas until the whole call is written, then everything appears at once.

Eager input streaming, also called fine-grained tool streaming, is the Claude API feature for this. It applies to user-defined tools and lets the application show a long tool input while Claude is still writing it, so slides can appear in a preview one after another. Two cautions apply. The streamed input can arrive as invalid JSON, so the application must handle that case before it runs the tool. And whatever happens early should be limited to actions that can be undone: drawing a preview is fine, while emailing the deck to a client is not.